Usage credits matter to the Spend Limits API only under one of the two Claude Enterprise billing types. An Enterprise plan is either usage-based or seat-based. Organizations on a seat-based plan must turn usage credits on as a prerequisite for the API. Organizations on a usage-based plan have no usage credits setup to do. The support article "How am I billed for my Enterprise plan?" explains how to tell which type a plan is.